`authorization_token` is the optional field in a server connection definition for the MCP connector, the Claude Messages API beta through which Claude calls tools on a remote MCP server. The definition also holds `type` set to `"url"`, the server's `url`, and a `name`. Definitions are items of the `mcp_servers` array:

```json
[{"type": "url", "url": "<server URL>", "name": "<server-name>", "authorization_token": "<optional>"}]
```

Leaving out the token gives a three-field object.